**The user profile and OAuth tokens after an unlink**

A user profile is the record that you create in your organization to link a customer in Linked billing (Claude Platform OAuth, beta). Unlinking the customer leaves that profile in place, and the Claude Console then shows it as **Unlinked**. The connection's OAuth tokens do not survive in the same way. They stop working, so the copies in your secret store can be deleted.